A refusal followed by a failed retry suggests two questions about the original Claude Messages API request. Did it set `speed: "fast"` while the backup model lacks fast mode? The setting carries over to the retry and can make it fail. Did it continue a message thread, as the SDK tool runner does unless configured otherwise? Retries fail on such requests. Both are limits of client-side fallback, the beta SDK middleware that sends refused requests on to your listed models.